Configuring thinking for a Claude request in C# needs no wrapper: the developer creates a concrete class such as `ThinkingConfigAdaptive` and assigns it directly to `Thinking` inside `MessageCreateParams`. The assignment compiles although the class differs from the property's declared type, because the Anthropic C# SDK provides an implicit conversion from each variant class to that type, `ThinkingConfigParam?`.

```csharp
// Implicitly converted to ThinkingConfigParam?
Thinking = new ThinkingConfigAdaptive { Display = Display.Summarized },
```